A crop-advice app for orchard growers calls Claude Fable 5.1 through the Claude API, and a second deployment on Amazon Bedrock is planned. The developer notices that the string naming the model, its model ID, differs between platforms:

- Claude API: `claude-fable-5-1`
- Amazon Bedrock: `anthropic.claude-fable-5-1`
- Amazon Bedrock (bedrock-runtime): `global.anthropic.claude-fable-5-1`

Then a colleague asks whether the app uses an alias or a pinned snapshot, and he cannot say what either term means.

He does not need to guess from the shape of the strings. The Claude Platform page "Model IDs and versioning" explains how model IDs, aliases and pinned snapshots work, all three together, at https://platform.claude.com/docs/en/about-claude/models/model-ids-and-versions. Reading it first lets him answer his colleague before he writes the Bedrock configuration. Claude Fable 5.1 is a legacy model, and Claude Fable 5.2 is the current Fable model.